A person who wants to try out or learn Atlan's Analytics Agent plugin can be guided through a demo built on sample data, metrics and dashboards. The same guidance covers picking a demo back up and recovering a sample that was paused after a setup error. The skill responsible for all of this is `analytics-demo`.